**Would `"ttl": 3600` get me sixty minutes of prompt caching on Claude?**

You have the right key, but the value for one hour is the string `"1h"`. TTL stands for time to live, the lifetime of a prompt-cache entry. In the Claude Messages API it is requested with `ttl` inside the `cache_control` object, and `type` stays `"ephemeral"`:

```json
"cache_control": {"type": "ephemeral", "ttl": "1h"}
```

On a `system` text block that ends the stable prefix of your prompt, the full marker looks like this:

```json
"system": [
  {"type": "text", "text": "<large shared prompt...>", "cache_control": {"type": "ephemeral", "ttl": "1h"}}
]
```

Compared with the basic marker `{"type": "ephemeral"}`, the added `ttl` key is the whole change.